Webull MCP is the name that the Webull listing in the Claude marketplace uses when it describes what the integration delivers. According to that listing, Webull MCP brings "institutional-grade market intelligence" by combining real-time data, deep analytics and portfolio visibility with "bank-level account security". The listing says the result is that users can research, monitor and act with confidence. These descriptions are the listing's own claims.